An engineer at a bicycle manufacturer wants to load the company's assembly manual into a Claude API memory store, a beta feature that holds text documents called memories. The manual exported as one text file of roughly 350 kB, and he plans to upload it in a single request.

That file is too large for one memory. The `content` of a memory is UTF-8 text with a maximum size of 100 kB, which is 102,400 bytes. The limit is counted in bytes, so he measures the UTF-8 file size instead of counting characters:

```bash
wc -c assembly-manual.txt
```

He then splits the manual by chapter, keeps each piece at or under 102,400 bytes, and creates one memory for each through `POST /v1/memory_stores/{memory_store_id}/memories`, using paths such as `/manual/frames.md` and `/manual/brakes.md`. Each response includes `content_size_bytes`, the size of the stored text in UTF-8 bytes.